`ResultMessage` is the message type that carries the session ID of a conversation run with `query()` in the Python Claude Agent SDK. Its `session_id` attribute identifies the session, and `result` holds the final text, which may be empty.

```python
from claude_agent_sdk import ResultMessage, query

async for msg in query(prompt=prompt, options=opts):
    if isinstance(msg, ResultMessage):
        session_id = msg.session_id
        text = msg.result or ""
```

Here `opts` is a `ClaudeAgentOptions` object. If no `ResultMessage` arrives, check the API key and the SDK version.